The director of a community theater is preparing a new season. She needs a page online for the shows, a single-sheet summary for local businesses, a sponsorship pitch, a year-end write-up for the board and posts for social media. She had assumed a slide tool would cover only the board meeting and that the rest would need other software.

Gamma covers the whole list. Although it makes presentations, Gamma, a visual communication platform on the Claude Marketplace, can also build websites, one-pagers, proposals, reports and social content in the same platform. Her needs map onto those formats directly: the season page is a website, the summary a one-pager, the sponsorship pitch a proposal, the board write-up a report, and the posts social content. She can produce all five in Gamma without moving to a different product for each format.